**`BetaToolsetToolUseBlock`**

`BetaToolsetToolUseBlock` is a three-way union in the Claude beta Messages API:

```
BetaToolsetToolUseBlock = BetaBrowserToolUseBlock or BetaComputerToolUseBlock or BetaToolUseBlock
```

The first two members are themselves unions, made up of block types for the browser toolset and the computer toolset. A toolset is a single `tools[]` entry that declares a whole tool family. The third member, `BetaToolUseBlock`, is the general tool use object.